**Can different workers or credentials share a message thread?**

*Our workers authenticate as different service accounts. Can any of them pick up a Claude message thread if it has the response ID?*

The ID alone isn't enough. A message thread (beta, `message-threads-2026-08-12`), the server-held conversation you continue by response `id`, is bound to whoever created it. A continue request from another organization, workspace, user or service account gets a 404 with `thread_not_found`. If a workspace key (legacy) created the thread, it remains with that key, so use that one key throughout.

On Claude Platform on AWS, sign each request of the thread with credentials for the IAM role or IAM user that created it. Arrange your workers so that all requests of one thread use the same workspace and the same API key, user or service account.